**Producing a manifest file or a consent link for Claude for M365**

Two outputs of a third-party platform deployment of the Claude Office add-ins have dedicated slash commands in the `claude-for-msft-365-install` plugin. An admin who needs the URL for granting Azure admin consent to the add-in's app registration gets it from `/claude-for-msft-365-install:consent`. When the need is a manifest XML customized for the organization's add-in, the command to run is `/claude-for-msft-365-install:manifest`.